Instructions that shape how a Claude Managed Agents agent behaves get the most room, up to 100K characters, in the `system` prompt. A summary of the agent fits in 2048 characters under `description`. Arbitrary tags belong in `metadata`, which allows no more than 16 pairs, 64 characters per key and 512 per value. None of the three is required when calling `agents.create()`.